Someone pastes an account address into the team chat with the note "share the key with this one." The recipient, a developer on a Claude-powered language flashcard app, has the Google Cloud permissions panel open and is one paste away from granting access to the company's encryption key.

She should ignore the pasted address. For customer-managed encryption keys (CMEK) with Google Cloud KMS, where the customer creates a key and lets Anthropic use it, access goes to one specific Anthropic service account:

```text
anthropic-cmek-client-us@gcp-anthropic-cmek-clients.iam.gserviceaccount.com
```

Only this address should be used, never one sent by email or chat. In the Google Cloud console it goes into the **New principals** field of the **Grant access** dialog. In the gcloud CLI it is passed in `--member`, prefixed with `serviceAccount:`. The account receives Cloud KMS CryptoKey Encrypter/Decrypter and Cloud KMS Viewer on the key itself.